An automated agent loop keeps going until Claude stops calling tools, so you may want an upper limit on the whole run. You may also want to redo a single truncated turn with a larger `max_tokens`. The tool runner, the beta loop helper in the Claude SDKs, handles both: it allows retries and parameter changes turn by turn, and the overall limit is set with `max_iterations`.